**`claude plugin`**

`claude plugin` is the Claude Code CLI command that manages Claude Code plugins. It works through subcommands, one of which is `install`:

```
claude plugin install code-review@claude-plugins-official
```

The command has an alias, `claude plugins`, so the singular and the plural spelling both reach the same plugin management command in a terminal.